`/v1/sessions/{session_id}/resources/{resource_id}` addresses one resource attached to a session in Claude Managed Agents (beta). Three operations share the path, and the HTTP method selects among them. `GET` runs GetResource, `POST` runs UpdateResource, and `DELETE` runs DeleteResource, which removes the resource from the session. Dropping the `resource_id` and sending `GET` runs ListResources.

```
GET    /v1/sessions/{session_id}/resources/{resource_id}
POST   /v1/sessions/{session_id}/resources/{resource_id}
DELETE /v1/sessions/{session_id}/resources/{resource_id}
GET    /v1/sessions/{session_id}/resources
```